A developer moving from direct Messages API calls to Claude Managed Agents will find the geographic choice in a new spot. With the Messages API, the location of inference is chosen per request, or inherited from a workspace default. With Managed Agents, it is fixed on the agent's model configuration and can be replaced for one session at session creation. In both products the setting is called `inference_geo`.